A freelance developer extending the email agent demo (anthropics/claude-agent-sdk-demos repository) counts incoming orders in a module-level variable, and she wants the tally saved where an on-screen panel can show it.

The demo's UI State and Components System stores data that survives across sessions. Backend actions and listeners, the TypeScript scripts that update this data, reach it through the `context` object. `context.uiState.get` reads a state by its ID, and `context.uiState.set` sets or updates it. Both calls are awaited:

```typescript
interface MyState {
  count: number;
}

const stateId = 'my_state';
const state = await context.uiState.get<MyState>(stateId);
const newState = { count: state ? state.count + 1 : 1 };
await context.uiState.set(stateId, newState);
```

The type argument on `get` tells TypeScript which shape comes back, and the same two calls work in an action or a listener.